Go developers who want the memory tool in a Claude API request do not describe it as a custom `ToolParam`, because Anthropic defines it and the Anthropic Go SDK ships a dedicated struct. That struct is `MemoryTool20250818Param`. It needs no explicit name or type, so `{}` is enough, and it enters the request's `Tools:` slice inside a `ToolUnionParam`.

```go
memoryTool := anthropic.MemoryTool20250818Param{}
```